A professor whose students practice in tribal court reads a setup question offering immigration, housing, family law and similar options, and none describes his work. The cold-start interview skill in Anthropic's legal-clinic plugin plans for this. It names tribal court among practices that may not fit, along with international human rights, military justice, environmental justice, entrepreneurship/transactional, appellate-only and mediation/restorative-justice clinics.

The skill tells Claude to invite him to describe the clinic in his own words: what it does, who it serves, which jurisdictions and forums, and what the work looks like. Claude then builds the profile from that description, skips or adapts questions that don't apply, and flags which template fields were filled, adapted or left empty. The stated reason: "A profile built from a forced fit is worse than a sparse profile built from what's actually true."